Up to 30 percent better response quality has been seen in tests from the order of a long Claude prompt. The figure is an upper bound, and the effect matters especially when the input is complex and spans several documents. It concerns inputs of 20k+ tokens, and the guidance covers current Claude models such as Claude Haiku 4.5 and the Claude 4.6 and later models. The ordering behind the improvement is the long context technique of placing the query at the end, after the documents.